The cold-start-interview skill in the corporate-legal plugin (Anthropic's claude-for-legal repository) follows a set order. Part 0, which covers the user's role and integrations, comes first, and the practice-area modules follow. The skill works from two seed documents: a diligence request list and one prior issues memo. It also has an extraction step that pulls out four things: categories, thresholds, memo format and AI tool config.